When Anthropic has verified a developer's identity, that developer's plugins are described as Verified in the Claude marketplace, where the label appears under the heading "Developer tier". One plugin showing this tier is a Pagespool tool that generates up to eight colors that fit together from one color or an idea. Its name is Color Palette Generator.